**Q: Getting `Unknown command: /usage-credits` in Claude Code. We're on an Enterprise trial. Why?**

Check your Claude Code version. For three kinds of organization, `/usage-credits` requires Claude Code v2.1.248 or later: self-serve Enterprise organizations, Enterprise trials, and Enterprise organizations billed through AWS Marketplace. In those organizations, earlier versions reject the command with exactly the message you saw, `Unknown command: /usage-credits`.

The command manages usage credits, which let you keep working past your plan's usage limit. Besides moving to v2.1.248 or later, make sure you signed in with your claude.ai subscription through `/login`, since `/usage-credits` isn't available with API key authentication and can be missing if your organization can't turn on usage credits.